**`thinking.type` retry in Claude Code**

`thinking.type` is the request value, `enabled` or `adaptive`, that Claude Code can switch when the upstream provider behind an LLM gateway refuses it. When a `400` says that one of the two values isn't supported, Claude Code retries once with the other type and keeps the `thinking` field in the request. Later requests to that model keep the switched type until Claude Code exits. Before v2.1.121, Claude Code didn't retry, so the error `thinking.type.enabled is not supported` reached the developer.